**I want a "how full is my context" readout at the bottom of Claude Code. Which numbers can my status line script use, and why do I see "null" right after starting?**

Look in the `context_window` object of the JSON that Claude Code passes to your status line command on stdin. It carries `total_input_tokens`, `total_output_tokens`, `context_window_size`, `used_percentage` and `remaining_percentage`. A nested `current_usage` object splits the token counts into `input_tokens`, `output_tokens`, `cache_creation_input_tokens` and `cache_read_input_tokens`.

The null you see is expected. Both percentages may be `null` early in a session. `current_usage` can be `null` too: it stays that way until the conversation has an API response, and after `/compact` it is `null` or all zeros until the next API call. Give the value a default:

```bash
jq -r '.context_window.used_percentage // 0'
```